The morning after IT rolled out a company-wide list of MCP servers for Claude Code, a product engineer finds that the connectors she uses through claude.ai are gone from her sessions. Nothing in her own settings brings them back.

This is the default behavior. A deployed `managed-mcp.json` takes exclusive control of MCP servers in Claude Code and suppresses the claude.ai connectors that Claude Code fetches itself. Users can't re-enable them, so the fix has to come from an administrator. The `allowAllClaudeAiMcps` key is a Boolean that works only in managed settings and defaults to `false`. Setting it to `true` loads those connectors alongside the deployed `managed-mcp.json`:

```json
{
  "allowAllClaudeAiMcps": true
}
```

The `allowedMcpServers` and `deniedMcpServers` lists still apply to the connectors it loads, and connectors delivered to a cloud session whose host carries a `managed-mcp.json` stay suppressed.